Skipping the `open(...)` call makes a Python upload to the Claude Files API shorter. Rather than opening the PDF yourself, name its location and let the Anthropic SDK (version 0.124.0 or later) do the reading, an approach that stays async-safe with `AsyncAnthropic`:

```python
import anthropic
from pathlib import Path

client = anthropic.Anthropic()
slides = client.files.upload(file=Path("slides.pdf"))
print(slides.id)
```

What `file` receives here is a `pathlib.Path`; any `PathLike` object is accepted in its place. No beta header is sent.